"Use when the user mentions contracts" tells Claude the occasion for an Agent Skill but leaves out its function. "Reviews NDAs and lists their key terms" gives the function and omits the occasion. Neither line meets the requirement alone, so combine them:

```yaml
description: Reviews NDAs and lists their key terms. Use when the user mentions contracts.
```

Covering both what the Skill does and when Claude should use it is mandatory for the `description` field in `SKILL.md` frontmatter.